**I assumed Cowork picks up whatever skills and plugins I keep in `~/.claude` for the Claude Code CLI. Doesn't it?**

No. Cowork, the part of the Claude Desktop app that handles longer agentic work, doesn't source its skills, plugins, and connectors from the CLI's `~/.claude` directory. It takes them from the configuration that you open by clicking **Customize** or **Plugins** in the Desktop sidebar, and that configuration syncs through your claude.ai account. The same sidebar entry is the single place to manage connectors, skills, and plugins in the app, so check there when something you expected is missing from Cowork.